**"cannot instantiate abstract class" and "incomplete type"**

"cannot instantiate abstract class", in a Zoom Windows SDK build, means a pure virtual method has no implementation; such methods are marked `= 0` in the SDK header, which should be checked for all of them. "incomplete type" means the compiler has only a forward declaration, so the header holding the full definition must be included. Both readings come from the build-errors guide of the Zoom plugin in Anthropic's knowledge-work-plugins repository.